The incident.io connector for Claude includes six escalation tools in its Claude marketplace listing. Four of them are `escalation_list`, `escalation_show`, `escalation_respond` and `escalation_stats`. The other two share the prefix `escalation_path_` and are named `escalation_path_list` and `escalation_path_show`. The same listing says the connector can analyze escalation response rates across an organization.